An unanswered question is the thing to look for when Claude's reply needs fixing before an app can use it. The developer identifies what the prompt failed to say and adds the answer as context, output format, or constraints. The same step applies after a revision on Claude Platform: if a fault is still present in the new replies, the prompt still leaves some question open, and that one gets answered too.